When binder-design jobs on a Kubernetes cluster never leave the Pending state, the Events lines of the pending pod are the place to look. Possibly every GPU node is busy; the pool may also require a node selector or toleration, or the cluster may use a different name for its GPU resource. The correction goes into the Kubernetes block of `TOOLS.md`, the file describing the user's tools to Claude. Binder Gauntlet, the guide in anthropics/life-sciences that gives this advice, points to its `cluster/README.md` for other problems such as OOMKilled, volume access modes and image pull errors.